The International Rescue Committee's teams in Burkina Faso needed much less coaching than tech projects of this kind normally require, Kristy Crabtree told Anthropic. They took the dashboard template that she and the Regional Measurement Advisor had made with Claude and ran with it because of its ease of use, saying things like: "I want to change this, and I actually just did it myself." They started to track things like targets versus actuals and associated grants, which Crabtree said she wouldn't normally have tracked on her own.